**Troubleshooting: a Managed Agents workflow run went idle and won't continue**

**Applies to:** Claude Managed Agents (beta) sessions with dynamic workflows, where the agent starts multi-thread workflow runs.

**Symptom:** a `workflow_run.status_idle` arrived and the run makes no progress.

**Find the cause.** The event carries no reason. Either the session's budget or your interrupt paused the run. Read the session's `stop_reason`: `budget_reached` points to the budget. If the session reports `requires_action` instead, search for a `session.thread_status_idle` with `stop_reason` `budget_reached` from one of its threads, or compare `usage.list_cost` on the session with its budget.

**If the budget paused it:** all open runs are paused and still open, and each that wasn't already idle received the idle event. Raise or remove the budget. Every run that the budget paused then gets a `workflow_run.status_running`, even one that had no thread at work. The session returns to `running` unless a call waits on your client.

**If your interrupt paused it:** a budget change can't be relied on to restart it. Send a `user.message` asking the agent to resume.

**"I interrupted during the budget pause and no run event came."** That is expected. The runs were already paused, so no second `workflow_run.status_idle` is sent, and the interrupt ends none of them.

**"I raised the budget and nothing started."** The session showed `budget_reached`, but nothing paused at the budget was left waiting: no run, no thread and no unread ending notice (the notice the agent gets when a run ends). A notice held by your interrupt doesn't count as waiting. In this case the session sends a new `session.status_idle` without `budget_reached`.